**Worked example: a six-month data scientist**

The worker-classification skill in the employment-legal plugin of Anthropic's claude-for-legal repository gives this sample request:

```
/employment-legal:worker-classification
We want to bring on a data scientist for 6 months, working out of our
SF office, using our tools, embedded in our analytics team.
```

Suppose the attorney adds at intake that the company wants a direct contractor. Once the applicable tests are researched, Step 3 has Claude score each factor or prong against the intake facts, such as the office location and company tools. The factors are drawn from the researched tests, not the skill file, and none is folded into a summary, so the attorney can tell clean factors from problem ones.

The contractor label holds only if all applicable tests for the relevant purposes support it. Should even one support employment, the facts meet the skill's standard for Employee (W-2).

Next comes the gap analysis, which the skill calls its most important output. It sets the intended structure against what the tests say the arrangement actually is. A 🔴 marks a conflict that is a significant misclassification risk and cites the specific test language. A 🟡 marks a weaker point, not disqualifying alone but adding risk in combination. A ✅ marks a factor supporting the intended classification.

Escalation is checked as well. Six months does not meet the trigger for engagements expected to exceed 12 months with no clear project endpoint. The others remain open: a strict-test jurisdiction combined with work core to the business (do not proceed without counsel review), a prior misclassification settlement or audit noted in the config, supervision of employees or significant budget authority, and a contested prong that would change the classification. Team-specific triggers in `~/.claude/plugins/config/claude-for-legal/employment-legal/CLAUDE.md` apply too.